**What saving `speed: "fast"` proves**

`speed: "fast"` requests fast mode for an agent in self-hosted Claude Managed Agents (the field is `Speed` in C# and Go). A successful save confirms one thing, that your server accepts fast mode for the model. It says nothing about the inference provider behind the server. If that provider doesn't serve the model in fast mode, the agent's turns can fail anyway. Include the field only when the server accepts it and the provider serves it.